A group spend limit in Claude Enterprise assigns one per-user monthly spend limit to an entire group, so every member inherits it without individual setup. Admins configure it at Organization settings > Usage > By group/tier. Each limit takes one of two forms: a specific dollar amount or "Unlimited." An individual limit set on a member always overrides the group limit, regardless of which one is higher.